**Locating a session by name in the agents view**

Opening the session with the best-matching name, rather than whichever row is on top, became the action of Enter in Claude Code's agents view on October 2, 2026 (version 2.1.288). That applied when using the `n:` filter or the name search added in the same release, which is bound to Ctrl+F. Moving between groups was assigned to Alt+↑/↓. Users who want other keys for these two actions or for rename can rebind them in keybindings.json.